**`requires_action` stop reason (Claude Managed Agents, beta)**

`requires_action` is the `stop_reason.type` on a `session.status_idle` event when the agent is blocked on one or more user-input events, such as a tool confirmation or a custom tool result. Its `event_ids` array lists the ids of the events the agent is blocked on. Resolving all of them moves the session back to running; resolving fewer re-emits `session.status_idle` with the remainder. Sessions with `async_tools` enabled can resume earlier. The ids below are placeholders.

```json
{
  "type": "session.status_idle",
  "stop_reason": {
    "type": "requires_action",
    "event_ids": ["EVENT_ID_1", "EVENT_ID_2"]
  }
}
```